**Wait tool entry in `tools`**

The wait tool is declared in a Claude API request with two fixed values and up to two optional fields. `type` is always `wait_20261101` and `name` is always `wait`. The optional fields are `max_wait_seconds`, which states the longest single wait, and `cache_control`, which works as on any tool. On a model that supports async tools, this entry gives Claude a way to wait for a slow custom tool's result. The smallest valid form is:

```json
{"type": "wait_20261101", "name": "wait"}
```